**Claude Code message: `Couldn't share the transcript.`**

This message means that a transcript share you accepted from a survey prompt did not complete. Uploads to Anthropic must fit within 8 MiB, so for a long session Claude Code progressively drops parts of the share. The message appears if no reduced version can be sent, or if a network or server error stops the upload. Where Claude Code writes a local archive instead of uploading (third-party providers, Claude apps gateway sessions, or no Anthropic credentials), it means the archive couldn't be written.